Victor wants to be the only one who decides which conversations appear on his screen in the Claude Desktop Code tab. From a local session, Claude can open another local or SSH session in split view, a side-by-side layout, on Claude Desktop v8.23656.0 or later. A deny rule in the permissions settings stops Claude in local sessions from opening sessions on screen.

He adds this to `~/.claude/settings.json`:

```json
{
  "permissions": {
    "deny": ["mcp__ccd_window__open_session_in"]
  }
}
```

The same rule can go in his organization's managed settings instead. One condition changes who has to act: if the organization sets `allowManagedPermissionRulesOnly`, Victor asks his administrator to add the rule to managed settings.